Price Target & Recommendation is a block in the valuation summary of the report template used by Anthropic's initiating-coverage skill (anthropics/financial-services repository). It lists the current price with its date, the price target, upside or downside as a percentage, a BUY / HOLD / SELL recommendation and a 12-month time horizon. Three catalysts follow, one near-term, one medium-term and one long-term, each with a timeframe. According to the repository's README, its agents draft work product for review by a qualified professional and do not make investment recommendations.